Some Java code needs to know right away that a whole Claude API response has the expected types, before any property is read. The Anthropic Java SDK doesn't run that check by default, and instead throws `AnthropicInvalidDataException` later, on direct access to a mismatched property. To move the check to the front for one response you already hold, call `validate()` on it.

```java
import com.anthropic.models.messages.Message;

Message response = client.messages().create(params);
Message message = response.validate();
```